A meeting goes into Salesforce with its real times in `StartDateTime` and `EndDateTime`, plus `Subject`, `Description`, `WhoId` and `WhatId`, and it is stored as an `Event`. Calls and emails are stored as a `Task` instead, with `Status` = Completed, the real date in `ActivityDate`, a `Subject`, `WhoId` and `WhatId`, and a `Description` holding the summary, never the transcript. The only difference between the two is `TaskSubtype`, set to Call or Email. This is the activity mapping of the `crm-autopilot` skill in Anthropic's small-business plugin.